**When my Claude Managed Agents stream drops mid-reply, what does fetching history give back, and what's gone for good?**

Use the consolidation pattern: on each reconnect, open the stream, fetch history, and dedupe by event ID. The history returns any buffered events emitted during the gap, such as a finished `agent.message`. The live-preview events `event_start` and `event_delta` are gone, because they exist only on the live SSE stream and are never persisted in `GET /v1/sessions/{id}/events` or any thread's event history. In the Python SDK's beta client:

```python
def connect_with_consolidation(client, session_id):
    stream = client.beta.sessions.events.stream(session_id=session_id)
    history = client.beta.sessions.events.list(
        session_id=session_id,
    )
    seen = set()
    for ev in history:
        if not ev.processed_at:
            continue  # still queued: the stream sends it once it's processed
        seen.add(ev.id)
        yield ev
    for ev in stream:
        if ev.id not in seen:
            seen.add(ev.id)
            yield ev
```

Your UI jumps from partial text to the full message.